# Reference: Layout of the legal-clinic Plugin

The `legal-clinic` folder in Anthropic's claude-for-legal repository holds Claude for Law School Clinics. This excerpt of its file tree shows the configuration, some of the skills and the working records.

```
legal-clinic/
├── .mcp.json
├── CLAUDE.md
├── deadlines.yaml
├── skills/
│   ├── cold-start-interview/
│   ├── draft/
│   ├── status/
│   ├── client-letter/
│   ├── form-generation/
│   └── plain-language-letters/
├── handoffs/
│   └── [YYYY-term]/
│       ├── _summary.md
│       └── [case-id].md
└── client-comms/
    └── [case-id]/
        └── log.md
```

**Configuration.** `.mcp.json` lists the general connectors that come with the plugin: Slack, for searching messages, reading channels and finding discussions, and Google Drive, for searching, reading and fetching documents. `CLAUDE.md` is the supervising professor's clinic configuration, and the cold-start interview, the professor's one-time setup, writes it.

**Skills.** Every folder under `skills/` doubles as a slash command in the form `/legal-clinic:<skill>`. The `draft/` folder, for instance, corresponds to `/legal-clinic:draft`. Two folders are deprecated and stay for reference only. `form-generation` points users to `/draft`, while `plain-language-letters` points them to `/client-letter` and `/status client`.

**Records.** Three fixed locations hold the clinic's working records. `deadlines.yaml` is the operational deadline ledger. Each semester gets a folder under `handoffs/`, which contains a `_summary.md` and one handoff memo per case, named by case ID. Each case also gets a folder under `client-comms/`, where `log.md` keeps that case's communication log.